**What comes back after deleting a user profile**

A developer who deletes a user profile through the Claude API receives an object in return. The call that produces it is `DELETE /v1/user_profiles/{user_profile_id}`, known as Delete User Profile, and anyone looking it up will find it under the beta part of the API reference. The name of the returned object type is `BetaDeletedUserProfile`.